**Resuming from the last event I handled**

*I assumed a Claude Managed Agents client should remember its position and carry on from there after a restart. Is that how Anthropic's Python loop does it?*

No, the reference custom tool loop starts over on every connect. With the stream open, it retrieves the session and exits if the status is `"terminated"`. Otherwise it clears its seen event IDs, its tool calls and their states, then rebuilds them from the whole event history, so nothing depends on what an earlier stream delivered.

```python
if (await sessions.retrieve(session.id)).status == "terminated":
    break
seen.clear()
calls.clear()
states.clear()
async for event in sessions.events.list(session.id):
    track(event)  # records calls and states
```

A tool that was running when the process died runs again, so make your tools safe to repeat.